`has_error` filters a listing of deployment runs, the per-trigger records in Claude Managed Agents (beta header `managed-agents-2026-04-01`), down to failures. Python passes `has_error=True` to `client.beta.deployment_runs.list`. Raw HTTP uses `GET /v1/deployment_runs?deployment_id=...&has_error=true`. TypeScript passes `has_error: true` and iterates with `for await`:

```typescript
for await (const run of client.beta.deploymentRuns.list({
  deployment_id: deployment.id,
  has_error: true,
})) {
  console.log(run.created_at, run.error?.type, run.error?.message);
}
```